**Can I validate a commit range?**

*Git lets me write `main..staging`. I want marketplace validation to check only what changed between them.*

That value fails with `400`, because `ref` cannot contain `..`. On the Claude Enterprise Plugins API's `validate_repository` endpoint, `ref` names one branch or one full 40-character commit SHA. It must be non-empty, at most 255 characters, and built only from ASCII letters, digits, `.`, `_`, `-`, `+` and `/`. A name like `fix#12` is refused for its `#`.

Passing those format checks does not mean the branch exists. If you send `staging` and the repository has no such branch, the call succeeds, and the report has `valid: false` with a `manifest_error` saying the branch was not found.